**REVIEW.md (anthropic-sdk-csharp): code comments**

`REVIEW.md` in anthropics/anthropic-sdk-csharp, the repository of the Anthropic SDK for C#, has one rule on comments with two triggers. A comment that restates the code is reported as Important. So is a comment that runs past three lines on a symbol that is not public. The length limit is stated only for non-public symbols, while the ban on restating the code carries no such condition.